A lab informatics administrator has a finished CSV of instrument results and is about to upload it to the system where her lab tracks its samples. She wants to know what to check first.

The instrument-data-to-allotrope skill, part of the bio-research plugin in `anthropics/knowledge-work-plugins`, has a flattening guide for converting hierarchical ASM JSON to flat tables. It names import into a LIMS (laboratory information management system), such as Benchling, STARLIMS or LabWare, as one reason to flatten, and it advises four checks before importing.

First, she should match column names to her LIMS schema's field names. Second, timestamps should use ISO 8601 date format; the guide's example timestamp is `2024-01-15T10:30:00Z`. Third, sample IDs should match existing sample identifiers in the LIMS. Fourth, she should check whether the LIMS expects units in separate columns or embedded in values. The guide's naming convention puts units in separate `_unit` columns, such as `viable_cell_density_unit`.